**Test plan: proving that a blocked tool stays blocked in each Claude SDK**

The Claude SDK tool runner (beta) yields each assistant message before tools execute, and some SDKs let the loop take over, that is, send the assistant message and `tool_result` blocks itself. A library that wraps the runner in seven languages should test this with a tool whose function only increments a counter. The expected outcomes differ by language.

1. **Java.** Call `runner.setNextParams(...)`. Expect zero executions.
2. **TypeScript and PHP.** Call `runner.pushMessages` or `$runner->pushMessages` with a `tool_result` for every call. Expect zero; that condition is required.
3. **Ruby.** Inside `each_message`, call `runner.feed_messages({ role: "assistant", content: message.content }, { role: "user", content: tool_results })`. Expect zero. Add a second test that denies repeatedly and confirms the wrapper's own turn counter ends the loop, because `max_iterations` ignores such turns.
4. **Python, take-over.** Call `runner.append_messages(message, tool_results)`. Expect the counter to rise: the function runs.
5. **Python, exit.** Call `runner.close()`, then `break`. Expect zero. The order matters, because a bare `break` stops the function while leaving the call pending.
6. **C#.** `runner.PushMessages(...)` leaves the function running, so test a gate in `Run` that returns a "user declined" result.
7. **Go.** `AppendMessages` is not a take-over, so test a gate in the tool's handler.

For the C# and Go gate tests, place the counter after the gate, where the real side effect would be. The tool is entered, but the guarded work should never happen.